An IT administrator at an architecture firm on a Team plan gets a complaint: an employee saw a friend move old phone-to-desktop Claude chats into a project, yet has no way to do the same.

This is expected for Dispatch, the retired limited beta feature in Claude Cowork. On Team, Enterprise, and Free plans, and for accounts with zero data retention or other compliance restrictions, only "Download files" is available. "Copy to project" is for Pro, Max, and Ultra plans.

"Download files" saves a zip file to the Downloads folder. The employee finds it in Claude Desktop on the computer used with Dispatch, under Settings > Desktop app, on the "Dispatch is going away" card. It is available on all plans, with one exception: organizations with the HIPAA configuration applied can't use either "Download files" or "Copy to project."